Signing off a month-end close, tracing a gap between on-chain and book balances, validating a roll-forward, investigating slippage or giving auditors a full package all lead to one TRES Finance export, the Ledger Reconciliation report. The tres-report-advisor catalog in the TRES Finance plugin for Claude Code ties the sign-off to the Summary tab's pass/fail and the on-chain comparison to the Historical tabs. Nearby alternatives it names are Asset Balances Archives for point-in-time snapshots, Cost Basis Roll Forward for cost basis, and Asset Roll Forward for a simpler check of quantities.